An essay-feedback tool at a tutoring company spends more per essay than planned, even with prompt caching on and unneeded tokens trimmed. The developer accepts that the next savings may cost some quality and wants to know which dials exist without adding a second model.

Claude Platform has five levers that set where a single Claude model sits between cost and intelligence: model choice, the effort level chosen for each request, re-running failures at a higher setting, budgets and caps, and an elapsed-time clock.

Where to start depends on one question: does the tool's current model have a newer version? If it does, the developer tests that upgrade first. If it does not, the first step is an effort sweep, which runs the same essays on the current model at different effort levels and compares cost and quality.